Staff at an architecture firm put a job label on individual chats, and some of those chats sit inside claude.ai Projects. The billing coordinator's spending report shows null for several rows that she believes were labeled.

On the Claude API's beta Get Cost By Dimension endpoint, `GET /v1/organizations/analytics/cost`, grouping by `tags.claude_apps[<key>]`, such as `group_by[]=tags.claude_apps[job]`, takes its value from one of two places:

- For usage with no `claude_project_id`, it shows the chat or session's value.
- Otherwise it shows the Project's value, which is null if the Project has no value for the key.

A value set on a chat or session while it's in that Project may or may not count. For work inside Projects, she should set the key on the Project. Grouping by these tags returns a 400 for a parent organization's API key or where the organization can't use them.